A developer at a veterinary-supply ordering platform is filling in a change ticket with two required fields: "Can this be reverted?" and "When does it start working?" The change turns on Enterprise Frontier Safeguards (EFS) for a Claude Platform workspace, and one side effect needs its own answers.

That side effect is Access Transparency, which records when Anthropic personnel access covered data. It turns on for the workspace when EFS does.

For the first field, the answer is no: Access Transparency is permanent for that workspace. For the second, it might record nothing for up to 2 hours after it turns on, so an empty record in that window doesn't show that no access took place. If the workspace already exists and carries traffic, some requests can also stay uncovered by Access Transparency for as long as they're kept.